Idira Secure AI Agents is a plugin from Palo Alto Networks that appears among the Claude marketplace plugins under the shorter title "Secure AI Agents". Its tagline reads "Secure AI agent access with identity-first controls." According to the listing, the plugin connects Claude to any MCP server and database, and it does so through one governed path called the Idira Identity Broker.